When porting request code from either Amazon Bedrock integration (`bedrock-mantle` or `bedrock-runtime`) to Claude Platform on AWS, check the credential and the headers. If you authenticate by API key, the Amazon Bedrock key gives way to a newly issued Claude Platform on AWS API key, and IAM must permit its use. Inference and resource requests also need a workspace header that is not applicable on Bedrock. Its name is `anthropic-workspace-id`.